**Q: My vendor emailed me a contract last week and it's still sitting in my inbox. Can the contract review in Anthropic's Small Business plugin pull it from there, or do I have to dig it out myself?**

It can pull it from Gmail. The contract-review skill in Anthropic's Small Business plugin, published in the GitHub repository anthropics/knowledge-work-plugins, includes a reference file named gmail-fetch.md. The file instructs Claude to use the Gmail MCP connector to find contract attachments in recent email. The connector is the link that gives Claude tools for working with your Gmail account, so this route depends on Gmail being connected. When it isn't, the same file has Claude ask you to forward the contract or attach the file directly.